**How to Add Resource Reading to a Python MCP Client**

A Model Context Protocol (MCP) client gains access to resources, the information a server exposes for direct inclusion in prompts, when you implement a `read_resource` function. The function makes a request to the MCP server and processes the response according to its MIME type. These steps follow the Python client in the Claude Academy course "Introduction to Model Context Protocol".

**Step 1: Add the imports.** The `json` module parses JSON content, and pydantic's `AnyUrl` type wraps the resource URI.

```python
import json
from pydantic import AnyUrl
```

**Step 2: Write the function.**

```python
async def read_resource(self, uri: str) -> Any:
    result = await self.session().read_resource(AnyUrl(uri))
    resource = result.contents[0]

    if isinstance(resource, types.TextResourceContents):
        if resource.mimeType == "application/json":
            return json.loads(resource.text)

    return resource.text
```

**Step 3: Check how the request is made.** The function accepts `uri` as a plain string. It converts that string with `AnyUrl(uri)`, passes the result to `self.session().read_resource(...)` and awaits the call.

**Step 4: Check which item is used.** The server's result has a `contents` list. The function takes the first element, `result.contents[0]`, because a client typically needs only one resource at a time.

**Step 5: Note the two return paths.** Callers receive a parsed object when the item is a `types.TextResourceContents` with `mimeType` equal to `application/json`, and they receive the raw `resource.text` otherwise.